**Why macOS asks your terminal for access during iMessage setup**

While setting up iMessage for Claude Code, you may see a macOS dialog requesting access for Terminal, iTerm, or an IDE. The app named is simply the one that started Bun, which runs the channel plugin. The request appears the first time the plugin's server reads your messages, and the correct response is **Allow**. What the server is trying to open is the macOS-protected Messages database, `~/Library/Messages/chat.db`, which the research preview iMessage channel depends on to deliver texts to your open session.